# The first releases of the Anthropic Foundry SDK for TypeScript

The Anthropic Foundry SDK for TypeScript is kept in the `anthropics/anthropic-sdk-typescript` repository, in the directory `packages/foundry-sdk`. It was added in version 0.2.0, which was released on 2025-11-18.

Version 0.3.0 was released on 2026-06-05 with one feature for the client and one for the API. The client gained support for middleware. On the API side, the release marked the model Claude Opus 4.1 as deprecated. A developer who reads older Foundry SDK code that targets Claude Opus 4.1 can therefore date the deprecation mark in this package to June 2026.

Thirteen days later, on 2026-06-18, version 0.4.0 changed streaming. While a response is being streamed, the JSON input for a tool call may be only partly available, and this incomplete data is called partial tool JSON input. Version 0.4.0 made the SDK parse that partial input lazily.

| Version | Date | Area | Change |
|---|---|---|---|
| 0.2.0 | 2025-11-18 | Package | The Foundry SDK was added. |
| 0.3.0 | 2026-06-05 | Client | Middleware support was added. |
| 0.3.0 | 2026-06-05 | API | Claude Opus 4.1 was marked as deprecated. |
| 0.4.0 | 2026-06-18 | Streaming | Partial tool JSON input became lazily parsed. |

A TypeScript project that is still pinned to version 0.2.0 of the Foundry SDK predates middleware support, the Claude Opus 4.1 deprecation mark and the lazy parsing change.